# Official MCP extensions and the matrix that tracks them

The Model Context Protocol (MCP) has a set of official extensions, and none of them is switched on automatically. Every extension is opt-in from both ends: an MCP client uses one only when the client and the server each declare support for it in the `extensions` field of their capabilities. A declaration from one side alone leaves the extension unused.

Because support varies from client to client, the MCP docs publish an Extension Support Matrix that shows which clients implement which official extension. It follows six of them:

1. MCP Apps
2. OAuth Client Credentials
3. Enterprise-Managed Authorization
4. Skills over MCP
5. Tasks
6. Events

The clients in the matrix are sorted by the role they play. *Host applications* are apps where people use MCP servers directly, such as chat assistants, IDEs and coding agents; Claude (web), Claude Desktop and Claude Code appear here. *Developer tools* serve the building, testing and debugging of MCP servers, and the group lists Postman, MCPJam, MCP Inspector and the mcpc MCP CLI. *Frameworks and SDKs* are libraries for building your own MCP client or agent, such as the MCP TypeScript SDK and the MCP Python SDK. A further group, *platforms and gateways*, covers products that manage or route connections between clients and servers.

The community maintains the matrix. Anyone who notices an inaccuracy, or wants to add or update information, submits a pull request to the `modelcontextprotocol/modelcontextprotocol` repository on GitHub.